A podcast host is preparing an episode on whether ready-made building blocks for AI agents create new products or only speed up ones that were coming anyway. She wants a direct statement from someone who shipped one.

Miguel Rios Berrios, CTO of the AI compliance company Parcha, gives one in Anthropic's case study. Speaking of Parcha's open-source intelligence research product, which researches businesses and individuals for compliance analysts, he says: "The Agent SDK unlocked this capability—we literally would not have built this product without it." He is referring to the Claude Agent SDK.

He explains the reach with an analogy from software work: "It allows us to reach every compliance person with a solution out of the box, in the same way that coding agents put power into every engineer's hands." The host reads both lines as his assessment of Parcha's experience.